**Decision guide: which refusal pattern fits your Claude API workload?**

When a request to the Claude API is refused, the way to recover depends on how the request was sent and what has already been tried. Fallback here means handing the refused request to a different model.

*You run a conversation and want your own code to control the retry.* Use client-side retry. Your code notices the refusal and resends the request to a second model. The conversation then stays with that second model.

*You show the response to a user while it is being generated.* Server-side fallback works with streaming. Your application can render text as it arrives, flag the place where a different model takes over, and determine the model that answered.

*You submitted many requests as a batch.* Work from the batch's results. Pick out the requests that were refused, then submit them to another model in a second batch.

*You already retried with a fallback credit token, and the API rejected the token.* Step down through simpler retries. Take care during this recovery that server tools are not run twice.

| Situation | Pattern |
|---|---|
| Own code handles the refusal | Detect, resend to a second model, stay on it |
| Streamed output | Server-side fallback, with the handoff marked |
| Batch | Collect refusals, send a second batch to another model |
| Credit token rejected | Progressively simpler retries, no repeated server tools |